**Bringing personal instructions and memory into a Claude Enterprise account**

Personal instructions from Claude Desktop on a cloud provider don't reach a Claude Enterprise account until the user imports them. In **Settings > Privacy > Import**, instructions the account still lacks come over with **Add instructions**. Memory can be imported from the same page after the memory settings have been turned on. The result of that import is not a verbatim copy, because Claude keeps what is useful and rephrases it as it saves to the user's memory. The action that does this is **Add to memory**.